The `metadata` object in `benchmark.json`, the Benchmark mode output of the skill-creator skill (Anthropic's claude-plugins-official repository), describes the benchmark run. Its documented fields are `skill_name`, `timestamp` (when the benchmark was run), `evals_run` (a list of eval names or IDs) and `runs_per_configuration` (the number of runs per config, e.g. 3). The schema example also includes `skill_path`, `executor_model` and `analyzer_model`.

```json
"metadata": {
  "skill_name": "pdf",
  "skill_path": "/path/to/pdf",
  "executor_model": "claude-sonnet-4-20250514",
  "analyzer_model": "most-capable-model",
  "timestamp": "2026-01-15T10:30:00Z",
  "evals_run": [1, 2, 3],
  "runs_per_configuration": 3
}
```